A trademark attorney has never used any of Anthropic's legal plugins. He starts with `ip-legal`, the intellectual property plugin in anthropics/claude-for-legal, and wonders whether he will face the same background questions each time he adds another one.

The plugin's setup skill, cold-start-interview, covers this case. Finding no shared company profile, Claude treats `ip-legal` as the first plugin he has set up. It gives the orientation and lets him choose the quick or full interview, then asks the company questions. The answers go into `~/.claude/plugins/config/claude-for-legal/company-profile.md`, following the template `references/company-profile-template.md` in the plugin root. After that, Claude continues with the questions that belong only to the IP plugin.

The skill has Claude tell him what happened: "I've saved your company profile — the other legal plugins will read it and skip these questions."